Notebook variables can carry a session id from one cell to the next, but separate cron invocations need that state on disk. The Claude Cookbook's repository reviewer script, `scheduled_review.py`, covers this with its `read_state` function. Whether a given run resumes the prior Claude Agent SDK session or performs a cold review from scratch depends on one file in the service directory: finding it means resume, and not finding it means start cold. The Python script keeps that file beside itself as `.last_review_session`.